**Q: If I ask for "a cutout" rather than saying "remove the background," does the background-remover part of the Background Remover plugin still apply? And do I end up with an actual file?**

Yes to both, going by its description in the Claude marketplace. The `background-remover` component of the Background Remover plugin is described as being for three kinds of request: removing the background of a photo or image, making a cutout, or producing a transparent PNG of a subject. A cutout is named explicitly, so that wording falls within its stated use. As for the output, the description says that the component delivers the result as a finished file with Background Remover by MegaScenes.